An MCP (Model Context Protocol) client that wants to use its HTTPS metadata URL as its client_id needs a way to learn whether a server accepts that. It finds out from the server's OAuth metadata. Where support is missing, the client can turn to pre-registration or to Dynamic Client Registration (DCR). Where the server does support Client ID Metadata Documents, its metadata says so with `client_id_metadata_document_supported: true`. This discovery step is defined in SEP-991, a proposal created 2025-07-07 that is now finalized and does not track later changes to the protocol.